**What credentials the archive call needs**

Fatima administers AWS accounts for a university lab. A researcher asks her what secret he needs in order to put away old agent sessions on Amazon Bedrock from a terminal, and she has to decide what to hand over.

Anthropic's example request for Archive Session, the beta Managed Agents endpoint on Amazon Bedrock, authenticates with AWS credentials. It is signed with AWS Signature Version 4 for the `bedrock` service. In curl, three pieces do the work:

```bash
--aws-sigv4 "aws:amz:$AWS_REGION:bedrock" \
--user "$AWS_ACCESS_KEY_ID:$AWS_SECRET_ACCESS_KEY" \
-H "x-amz-security-token: $AWS_SESSION_TOKEN"
```

The first option names the region and the `bedrock` service for signing. The second passes the access key ID and secret access key joined by a colon. The header carries the AWS session token. Fatima arranges for the researcher to have those three credential values plus the region.